**Receiving mobile alerts from Claude Code**

Mobile alerts sent at Claude's own discretion arrived on April 15, 2026, with Claude Code 2.1.110. A user who wanted them needed Remote Control turned on and also needed the "Push when Claude decides" config enabled. With both in place, Claude could send mobile push notifications through the feature introduced in that release, the push notification tool.